**How many rows should I expect per model when I break a month's cost down by charge type and token type? Python sample appreciated.**

Eight per model. Five have the cost type `tokens`, one for every token type (`cache_read_input_tokens` is one of them), and the other three are `web_search`, `code_execution` and `session_usage`. This call to the beta Usage and Cost Analytics API covers September 2026:

```python
client = anthropic.Anthropic()

rows = client.beta.organization.analytics.cost.list(
    starting_at="2026-09-01T00:00:00Z",
    ending_at="2026-10-01T00:00:00Z",
    group_by=["model", "cost_type", "token_type"],
)

for row in rows:
    print(
        f"{row.group.model} {row.group.cost_type} {row.group.token_type}: {row.cost.amount}"
    )
```

`row.cost.amount` is a decimal string in cents, after discounts and before credits. With this grouping, `requests` is `null` on every row. The SDK sends the beta header and fetches the remaining pages as you loop.